**Permission setting in the new Claude experience**

The new Claude experience, which combines chat and Claude Cowork, has a permission setting in the message box with two choices. Auto is rolling out as the default on Pro, Max, Ultra, and Team plans. Manual is the default on Enterprise plans, except in the Cowork side panel in Chrome. A user who last chose Manual in a given browser or app keeps getting Manual for new conversations there. Someone who hasn't picked a mode starts new conversations in the default.